The final result of a successful background call, in Anthropic's async tool loop tutorial for the Claude Messages API, is a `tool_result` block with no `status` field. It reuses the `tool_use_id` of the original call and holds the tool's output as `content`. In the Python program, where `future` is the finished background job:

```python
{
    "type": "tool_result",
    "tool_use_id": tool_use_id,
    "content": future.result(),
}
```

Running and failed results in that program differ by including a `status`.